Ask a gardening app "Will it frost tonight, and is my soil dry?" and it answers only the frost half. The developer's code reads the first tool request in Claude's reply and ignores everything after it.

The cause is parallel tool use, which the Claude API has on by default. On a supported model such as `claude-opus-5-6`, Claude may call multiple tools in a single response. That response has a `stop_reason` of `tool_use`, and the one assistant turn can hold several `tool_use` blocks, each a request to run one tool. The developer didn't have to enable anything for this to happen.

The fix in the Python SDK is to gather every such block:

```python
tool_uses = [block for block in response.content if block.type == "tool_use"]
```

Each entry in `tool_uses` then needs its own `tool_result` block, and all of them go back in the next user message.